A catering company's menu costing agent edits quote files all afternoon and now and then searches the web for ingredient prices. Old file views can go, but the price findings are consulted again for every quote. The developer also wants each cleanup to remove a meaningful amount.

Two options of tool result clearing, a beta context editing strategy on the Claude API, cover these wishes. `exclude_tools` lists tools that are left out of clearing, and the optional `clear_at_least` sets the minimum number of tokens to clear. For `claude-opus-5-6`, the Python call to `client.beta.messages.create` takes:

```python
betas=["context-management-2025-06-27"],
context_management={
    "edits": [
        {
            "type": "clear_tool_uses_20250919",
            "clear_at_least": {"type": "input_tokens", "value": 5000},
            "exclude_tools": ["web_search"],
        }
    ]
},
```

The `web_search` tool is now excluded, so its price results remain, and each clearing removes at least 5,000 tokens. The minimum matters because clearing invalidates cached prompt prefixes and incurs cache write costs.